In Message Batches, `block_binding` is set item by item. The object carries `prefix_mismatch_behavior`, which governs thinking blocks that fail Claude's prefix check, the test that content ahead of a block hasn't changed. It nests under `thinking`, which in a batch item lives inside `params`:

```json
"params": {"thinking": {"type": "adaptive", "block_binding": {"prefix_mismatch_behavior": "error"}}}
```

With `"error"` as shown, the item resolves as `errored` when a block fails the check. The setting belongs to the beta enabled by `anthropic-beta: thinking-binding-controls-2026-08-01`.